**Q: New to Claude Managed Agents here. I have a session created. Do I send my first instruction and then start listening, or the other way round?**

Listen first. Runtime code for a Claude Managed Agents session should open the event stream before it sends the kickoff event. The event stream is how your client receives what happens in the session, such as tool-use and status events. The kickoff is the event that sets the agent working: either `user.define_outcome` with a rubric, or `user.message`. You pick one of the two, never both.

The order is:

1. Create the session with `sessions.create()`.
2. Open the session's event stream.
3. Send the kickoff event.
4. Process events from the stream.